Users are not assigned, and rooms are not started, immediately after room creation in the breakout room workflow that the partner-built Zoom plugin for Claude shows for the Zoom Windows Meeting SDK. Those two actions are placed in their own handler:

```cpp
void OnRoomsCreated(IBOCreator* creator, IBOData* data, IBOAdmin* admin)
```

Between the calls to `IBOCreator::CreateBO`, such as `creator->CreateBO(L"Team Beta")`, and this later handler, the code waits. What it waits for, as step 3 of the workflow, is the `onCreateBOResponse` callback.